**devexpress-xaf-application-model**

`devexpress-xaf-application-model` is the Dx Xaf skill for changing or explaining the XAF Application Model. Dx Xaf is a Claude marketplace plugin for DevExpress XAF (eXpressApp Framework). The Application Model here means the `.xafml` files that the Model Editor edits, and the skill names two of them: `Model.DesignedDiffs.xafml` and `Model.xafml`. Its description gives an ordering instruction: load the skill first, before reading or editing any `.xafml` file.